**Q: Our log export includes `link_id` from the provisioning link events. Isn't that effectively a secret? Could anyone who reads it redeem the link?**

No, the `link_id` is not a bearer credential, so possessing it is not enough to redeem anything. An agent proxy provisioning link is the one-time link an organization owner generates so that a teammate can submit a credential into an agent proxy profile. Redeeming that link requires an org-member session.

In the `ccr_agent_proxy_provisioning_link_generated` activity returned by the Compliance API (`GET /v1/compliance/activities`), `link_id` exists for correlation only. Use it to tie the generation event to the other activities that carry the same field: `ccr_agent_proxy_provisioning_link_submitted`, `ccr_agent_proxy_provisioning_link_enabled`, `ccr_agent_proxy_provisioning_link_revoked` and `ccr_agent_proxy_provisioning_credential_rejected`.